It is Amara's first week as a marketing coordinator at a nonprofit. Her team has added a tag management plugin to Claude, and she does not yet know what operations it offers, how to pick the right account, or how files fit in.

Google Tag Manager by Markifact includes a skill for this stage, called `getting-started`. The plugin's Claude marketplace listing says the skill teaches how to use the Markifact plugin in three areas: discovering and running marketing operations, selecting connections and accounts, and working with files. These line up with Amara's three questions.

The listing also says when the skill applies: "Use for onboarding or guidance on the plugin's workflow." So `getting-started` suits Amara as a newcomer, and it also suits a teammate who has used the Markifact plugin before and wants guidance on its workflow.